# Design note: quick fixes to avoid in MCP tunnel operations

Several MCP tunnel errors in Claude Enterprise invite a fast response that can break a working install or bring in something unverified. A runbook for Helm or Docker Compose should put a check ahead of each one.

**Revoking a certificate authority (CA) to free a slot.** A tunnel holds no more than two CAs, and setup logs `maximum of 2 non-archived certificates` when a new one doesn't fit. Revocation takes effect at once: an install still using that CA fails its requests until an Owner adds the CA back or the operator replaces it. Revoke only an unused certificate, with an Owner. Then rerun setup, or add the cluster or host again if the failed install was removed, and finish with a test tool call.

**Revoking a CA that setup refused.** After `the CA that you supply is not usable`, the rest of the message states the requirement. When a new CA is needed and no install uses the refused one, an Owner revokes it before the new CA is added. A CA that can't issue a server certificate for its full 90 days calls for the replace-your-own-CA procedure, and if it is in use, nothing is revoked at this stage. Other cases add the new CA to the tunnel before supplying it. A first install repeats the **Your own CA** step.

**Revoking a wrongly stored key.** `HTTP 401 Unauthorized` in the tunnel client's log calls for checking the token's status on the tunnel's page and replacing the connect token. A setup token or other key stored by mistake still works elsewhere, so check its other uses, then revoke it.

**Copying a digest.** With Helm's `chart reference digest mismatch`, the registry's digest can belong to a replaced chart. Compare your version and digest with your records or the releases list, and contact the Anthropic account team if both are correct.